A podcast platform has one overnight job that should retry failed Claude requests more persistently and send them to a different address. Its developer built a second client just for that job, duplicating the pools that the main client already holds.

The Anthropic Java SDK offers `withOptions()` for this case. Called on any client or service, it applies a temporary configuration change while reusing the same connection pool and thread pools:

```java
AnthropicClient client = AnthropicOkHttpClient.fromEnv();

AnthropicClient clientWithOptions = client.withOptions(optionsBuilder -> {
    optionsBuilder.baseUrl("https://example.com");
    optionsBuilder.maxRetries(42);
});
```

The overnight job sends its requests through `clientWithOptions`, which uses the new base URL and retry limit. Everything else keeps using `client`, whose settings stay as they were, since `withOptions()` has no effect on the original client or service.